**How to replace, clear, or keep a Claude Tag Bundle's instructions**

In the Claude Tag API (beta, Claude Enterprise organizations only), a Bundle's instructions are changed through Update Bundle. The field is `instructions`, spelled `Instructions` in the C# and Go SDKs. What you put in the JSON body decides the outcome.

**To replace them,** send text. The API stores it in place of the old instructions and trims nothing.

```json
{"instructions": "Answer in short paragraphs.\nList open questions last."}
```

The line feed in this example is allowed. Tabs, line feeds, and carriage returns aren't treated as hidden characters.

**To clear them,** send an empty string.

```json
{"instructions": ""}
```

A `null` value in the body also clears the instructions, but it's the less reliable choice. Some clients drop `null` fields before sending the request, and a request without the field leaves the instructions as they were.

**To keep them,** leave `instructions` out of the body.

Before sending text, check it against the three conditions that produce `400`:

1. It is longer than 10,000 bytes of UTF-8. The limit counts bytes, not characters.
2. It is not empty but has nothing visible, such as white space alone.
3. It contains hidden characters, such as control characters, directional formatting characters, or runs of invisible characters.

Checks 2 and 3 are skipped when the text is identical to what the Bundle already stores.

Don't verify the change in a Claude Tag session that was already under way. Running sessions hold on to the instructions they started with, so they show the earlier text's effect even after the update succeeds.